Neither initializing the SDK nor joining the session is assumed to have worked in the Zoom plugin's Android Video SDK example. Both results are verified before the next step runs: the initialization result before the session listener is added, and the join result before video and audio start. The example, from the partner-built Zoom plugin in Anthropic's anthropics/knowledge-work-plugins repository, does this with two calls to Kotlin's `check`, on `initResult` from `videoSdk.initialize(initParams)` and on `joinResult` from `videoSdk.joinSession(...)`:

```kotlin
check(initResult.isSuccess) { "SDK init failed" }
check(joinResult.isSuccess) { "Join failed" }
```